Payments, card issuance, sponsorship lending and online gaming programs are the four areas in which one small North American bank powers solutions for fintech companies nationwide. That bank is MVB Bank, which dates from 1999. Alongside the fintech work, MVB offers traditional retail banking and commercial banking in the markets where it is already established. Anthropic's case study on the company lists its industry as financial services.